**Want my Managed Agent to stop fetching web pages but keep search. How?**

List only the fetch tool in the toolset's `configs` array and mark it disabled. In Claude Managed Agents (beta), the toolset is the `agent_toolset_20260401` entry in the agent's `tools`, and `configs` addresses individual tools by name:

```json
"tools": [
  {
    "type": "agent_toolset_20260401",
    "default_config": { "permission_policy": { "type": "auto" } },
    "configs": [
      { "name": "web_fetch", "enabled": false }
    ]
  }
]
```

`web_fetch` and `web_search` are separate names, so this entry turns off fetching only. To turn search off later, add `{"name": "web_search", "enabled": false}` to the same array. The neighboring `default_config` field holds the toolset's default permission policy, set here to `auto`.